To move bitrate, latency, jitter and packet loss from a Zoom webhook into a monitoring dashboard, a handler checks the event name for the `qss.` prefix, takes `meeting_id`, `participant_id` and `metrics` from the payload, and forwards the values. Outside that check, it replies with `res.status(200).send()`.

```javascript
app.post('/webhook', (req, res) => {
  const { event, payload } = req.body;

  if (event.startsWith('qss.')) {
    const { meeting_id, participant_id, metrics } = payload;

    dashboard.ingest({
      meetingId: meeting_id,
      participantId: participant_id,
      bitrate: metrics.bitrate,
      latency: metrics.latency,
      jitter: metrics.jitter,
      packetLoss: metrics.packet_loss
    });
  }

  res.status(200).send();
});
```

This JavaScript route is the sample that the partner-built Zoom plugin for Claude gives for handling Zoom Quality of Service Subscription (QSS) events.